Likely stuck deals, the top deals by value and a view of deals by stage are three things that one command in the ActiveCampaign plugin for Claude brings to the surface. It does so alongside a review of how the deal pipeline is structured. The slash command to run for this is `/deal-pipeline-review`.